**Questions and answers: who Grab's Merchant AI Assistant serves and how it speaks to them**

The Merchant AI Assistant is a Claude-powered advisor that Grab, the Southeast Asian super-app, offers its merchant partners. These answers follow Anthropic's customer case study, which does not identify the Claude version in use.

**Why did tone matter when Grab picked a model?**
Grab's users vary widely. The case study says that Claude's ability to maintain an authentic and empathetic human tone when engaging with that range of people was especially important to the decision.

**Does the quality of advice depend on a merchant's size or language?**
The study says it does not. Its example is that a small vendor in Bangkok gets the same quality of advice as a large restaurant chain in Jakarta, and each gets it in the language they prefer. The deployment across diverse regional markets is presented as a showcase of Claude's multilingual capabilities.

**Do consumers gain anything from a tool built for merchants?**
According to the study, they can, once merchants put the recommendations into practice. Adding menu photos, launching targeted promotions, and optimizing listings are its examples. Consumers can then find a platform with engaging offers and diverse options.

**What does the study mean by a "virtuous cycle"?**
The phrase names a chain of effects: merchants follow the Assistant's advice and perform better, better-performing merchants lead to satisfied customers, and the Grab platform is strengthened as a result.